`entry.ID` and `entry.Type` describe one resource on a Claude Managed Agents (beta) session, where a resource is something attached to the session, such as a file. Each `entry` is an element of the `Data` field in the result of `client.Beta.Sessions.Resources.List`. That Anthropic Go SDK method is called with a context, the session ID and an empty `anthropic.BetaSessionResourceListParams{}`.

```go
listed, err := client.Beta.Sessions.Resources.List(ctx, session.ID, anthropic.BetaSessionResourceListParams{})
if err != nil {
    panic(err)
}
for _, entry := range listed.Data {
    fmt.Println(entry.ID, entry.Type)
}
```